On her laptop, a data engineer named Hana starts a second Claude Code session and gives it the same name as one still running. She wonders which will receive messages addressed to that name, and whether she can control what other sessions send her.

Claude Code 2.1.232 made interactive sessions on one machine keep unique names. When a session is started with, or renamed to, a name that another live session already uses, it gets a `name-word-word` variant instead, and Claude Code tells the user about it.

For incoming traffic, the same release added a `/config` row called "Messages from your other sessions", where Hana chooses whether inbound cross-session messages are accepted, held or refused. A second new `/config` row, "Dialog expiry", arrived in that release too.